Each morning, Sofia, a freelancer contracting for a larger firm, restarts Claude Code several times in the hope that a warning about the firm's settings goes away. It keeps returning.

A better approach is to act on the cause that Claude Code's "Remote managed settings failed to load" warning names in parentheses. For a network cause, Sofia checks that her machine can reach `api.anthropic.com`. For an authentication cause, she checks her sign-in with `/status` inside Claude Code. For the full diagnostic she can run `/status` or, from her shell:

```bash
claude doctor
```

One cause is not hers to fix: for `no setting in the server response could be applied as written`, the firm's administrator has to correct the server-managed settings on the server.